dd-meeting-prep, Anthropic's private-equity skill for due diligence meetings, has a Benchmarks & Context step that tells Claude to provide relevant benchmarks for each key topic. Four kinds are listed: industry growth rates and margin profiles; comparable company metrics, if a comps (comparable companies) analysis exists in the session; data points from the CIM (confidential information memorandum) or data room that warrant follow-up; and discrepancies between different data sources that need clarifying.